**Using your own token rates for budget calculations**

Session budgets on a self-hosted Claude Managed Agents server are tracked against a computed cost, which starts from Anthropic's list prices as they were when that server version was released. To use other rates for a model, supply an input price and an output price, each in US dollars per million tokens and each in quotes. Models left unlisted stay on their defaults. No environment variable carries these rates; they go in the settings file under `pricing.models`.